**Status line and /context disagree**

*I've used Claude Code for a while and expected my status line's context number to match `/context` exactly. Right now `/context` is higher. Which one is wrong?*

Neither. The two measure slightly different things. The status line reports the counts from the last API response. The `/context` command starts from there and adds an estimate for messages added since that response, so it can read higher until the next response arrives.

For the simplest accurate view of context state in your script, use the `used_percentage` field, found under `context_window` in the JSON session data that Claude Code sends on stdin:

```bash
input=$(cat)
echo "$input" | jq -r '.context_window.used_percentage // 0'
```

The `// 0` fallback covers the period before the first API response, when fields may be `null`.